A site reliability engineer plans to refresh the encryption key behind one of her company's Anthropic Workspaces. Her first idea is to create a second key and point the Workspace at it.

That approach is not available. The Anthropic Terraform provider (public beta) documents the field `external_key_id` in its `anthropic_beta_workspaces` data source: it holds the ID of the customer-managed encryption key (CMEK) configuration for the Workspace, and it is write-once. After a key is attached to a Workspace, it cannot be detached, and it cannot be replaced with another.

Rotation takes place at the cloud provider instead. To rotate key material, she rotates the underlying key on her cloud KMS. The Workspace's `external_key_id` stays the same through the rotation, so Terraform code that reads this attribute sees the same ID before and after.